The session-level `list_cost` in Claude Managed Agents (beta) is the authoritative measure of a session's consumption at public list rates. Each thread reports a `list_cost` of its own, but those values are not an exact breakdown of the session figure. They are rounded separately for each thread, and they omit the session's running-time cost. A total built from them won't match the session value exactly.